A genealogy assistant on Claude Mythos 5.1 keeps its data in tables of people, records and questions. When a user returns the next day, the Python backend assembles the Claude API conversation afresh from those tables, and the reasoning from the day before is lost.

Claude Mythos 5.1 has preserved thinking: each `thinking` block carries a `signature` that records the system prompt, the tools and every earlier message. The API checks that record against what the app sends. After a mismatch, later reasoning is dropped (`drop_block`) or the request fails (`error`). A history regenerated from domain tables can differ from what went out originally.

The fix is to store the wire form beside the family data. The app saves the `messages` array exactly as sent, appends the assistant content exactly as received, and replays that stored copy on each request. The tables serve the interface and never generate history.